**Code review: automation and gateway config, checked against Claude Code 2.1.318**

The comments below come from reviewing a team's operations changes against Claude Code 2.1.318, released November 4, 2026.

**Comment 1: the log filter for the self-hosted runner.** The branch contains this line:

```bash
grep 'retryable=true:' orchestrator.log
```

Please update it. The release changed `nack session=…` lines to end their fields with `reason=…` after `retryable=…`, and scripts matching `retryable=true:` or `retryable=false:` have to change. Check which stream feeds this file too. The `ok session=…` line moved from stderr at debug level only to stdout at every log level, and it carries `reason=…` after `jti=…`.

**Comment 2: the sign-in check.** The nightly job parses `claude -p` JSON results and looks for `loginExpiresAt`. That name belongs to `claude auth status`. For the date a stored claude.ai sign-in ends, JSON results use `credential_expires_at`. The job that uses text output should keep stderr, because the release added a one-line warning there that starts 10 days before the sign-in ends.

**Comment 3: browser discovery in cloud sessions.** The screenshot tool is not Playwright, and the branch searches the disk for a browser. The release added the usual Chrome names to cloud sessions, so such tools can find the built-in Chromium through `google-chrome` and `CHROME_PATH`. Use one of those.

**Comment 4: the Claude apps gateway proxy list.** Two proxies were added to `listen.trusted_proxies`. Confirm that each one adds the connecting address to `X-Forwarded-For` itself. The gateway's log hints were updated in this release to say that only such a proxy should be listed.